**From inside the container, what does my tool look like to Claude's Python? Keyword arguments? A parsed object as the return value?**

Neither. In programmatic tool calling on the Claude API, each tool that allows a code execution caller (through `allowed_callers`) appears as an async Python function. It takes a single dict of arguments and returns a string, namely the text of the `tool_result` you send back.

Because the functions are async, Claude's code can run several calls in parallel with `asyncio.gather`:

```python
west, east = await asyncio.gather(
    query_database({"sql": "<sql>"}),
    query_database({"sql": "<sql>"}),
)
```

Here `west` and `east` are both strings. The code parses them itself when it needs structured data.